Partway through bringing her chats from Claude for Government Web (the web app) into Claude Desktop, a librarian at an agency research office sees the process fail. She hesitates to touch anything, unsure whether her conversations were moved halfway.

The import only copies data. If it fails, the thing to do is try it again: in Claude Desktop, open **Settings**, then **Import & export**, and click **Import…**. If it keeps failing, or if something is missing afterward, she should ask her administrator.

Before reporting a missing item, she can check whether it was ever meant to come over. Projects other people shared with her, files other people added to her projects, and files she added to someone else's project all stay behind.